**What do I actually pass in PHP to turn on server-side refusal fallbacks?**

Two named arguments, both on the beta messages method of the Anthropic PHP SDK. `fallbacks` lists the model to use when the request is refused, and `betas` carries the beta header that enables the feature. For Claude Fable 5.2:

```php
$message = $client->beta->messages->create(
    model: 'claude-fable-5-2',
    maxTokens: 16000,
    messages: [
        ['role' => 'user', 'content' => 'What is the capital of France?'],
    ],
    fallbacks: [['model' => 'claude-opus-4-8']],
    betas: ['server-side-fallback-2026-07-01'],
);
```

Notice the nesting: `fallbacks` is an array of arrays, and the inner one has a `model` key. The call goes through `$client->beta->messages`, since this is a beta feature of the Claude API, and it applies where the provider supports server-side fallbacks.